When a user creates a file, downloads a file or deletes a skill on the Claude Platform, the action is of a kind that an organization's audit log can capture. Anthropic collects such user-driven creations and modifications of resource data into one category, meant for actions that may affect data or let resources access sensitive information. Direct interactions with the model are left out of it. In the Compliance API, announced March 30, 2026, the category is named "resource activities."